An archivist at a museum submitted a set of oral history recordings for transcription overnight. The job was accepted, yet by morning no transcripts had appeared in storage.

The museum's pipeline uses batch jobs in Zoom Scribe, Zoom's product for file and storage transcription. When a batch job is accepted but outputs never appear, the Scribe troubleshooting guide ("Common Drift and Breaks") in the partner-built Zoom plugin of anthropics/knowledge-work-plugins lists four likely causes: an S3 URI/auth mismatch, expired STS credentials, an output layout/URI mismatch, or an unreachable webhook endpoint if the app relies on callbacks.

The guide says to check the job summary and the job's files at these paths, along with cloud storage permissions:

```
/jobs/{jobId}
/jobs/{jobId}/files
```

The archivist passes the job ID to the museum's developer, who looks at both endpoints and then at the storage permissions.